**The LogRocket plugin for Claude Code**

The LogRocket plugin, listed in the Claude plugin marketplace, links Claude Code to LogRocket. Once connected, a user can query four kinds of LogRocket information in natural language: session replays, metrics, issues and user behavior.

Its marketplace listing names four jobs that the plugin supports. The first is investigating bugs that users have reported, which is done by searching for session replays and watching them. The second is analyzing patterns in how features are used. The third is identifying regressions after a deployment, and the fourth is surfacing high-impact issues. According to the listing, all four can be done without leaving the terminal.

Behind these jobs are six tools that the plugin provides:

1. `list_organizations`
2. `list_projects`
3. `use_logrocket`
4. `find_sessions`
5. `watch_sessions`
6. `build_metric`

LogRocket data does not have to be examined in isolation. The listing states that it can be combined with a team's backend observability tools for comprehensive end-to-end debugging. A developer working in Claude Code can therefore put the session replays, metrics and issues from LogRocket next to what those backend tools report about the same problem.